Rafael is building an inventory table of his organization's federation rules and must choose its columns. He also has a log line containing a string that starts with `fdrl_` and wonders what it identifies.

The example response for List Federation Rules (`GET /v1/organizations/federation_rules`, Claude API beta organization API) helps with both. A rule object there has `type` set to `"federation_rule"` and an `id` with the `fdrl_` prefix, such as `fdrl_01SDCCSbTxrXDpWc1phhtcfK`. It also carries `name`, `description`, `attributes`, `issuer_id`, `issuer_name`, `match`, `target`, `oauth_scope` and `token_lifetime_seconds`. This excerpt uses the example's placeholder values:

```json
{
  "id": "fdrl_01SDCCSbTxrXDpWc1phhtcfK",
  "type": "federation_rule",
  "name": "prod-deploy-pipeline",
  "attributes": { "foo": "string" },
  "issuer_id": "issuer_id",
  "issuer_name": "issuer_name",
  "oauth_scope": "oauth_scope",
  "token_lifetime_seconds": 0
}
```

`match` and `target` are nested objects. To fetch real rows, Rafael needs an `org:admin` OAuth access token, not an Admin API key.